Under `always_ask`, a Claude Managed Agents tool call pauses for the developer's decision, and the same thing happens under `auto` when no determination is reached. A Go event loop has to notice that pause so it can answer with allow or deny. The sign is on the streamed event: its `EvaluatedPermission` field equals `anthropic.BetaManagedAgentsAgentEvaluatedPermissionAsk` in the Anthropic Go SDK's beta sessions API.

```go
current := stream.Current()
paused := current.EvaluatedPermission == anthropic.BetaManagedAgentsAgentEvaluatedPermissionAsk
if paused {
    fmt.Printf("tool call %s is waiting for a decision\n", current.ID)
}
```